Task 4, Chart Generation, is the step of Anthropic's initiating-coverage skill (equity-research plugin, financial-services repository) that creates the visuals for an initiation report. It produces 25-35 professional financial charts as PNG or JPG files at 300 DPI. The skill directs Claude to load its detailed instructions from `references/task4-chart-generation.md` before running the workflow. Twenty-five charts is the minimum, and the skill explicitly rejects stopping at 10-15. Low-quality or placeholder images may not be used.